Claude for Government's prioritized support path is a specialized process for reaching Anthropic Support. Anthropic designed it so that an agency's sensitive information remains secure while the agency receives the help it needs. Access is limited by role: Claude for Government Desktop Org Admins and Tenant Admins are the only users who can open a request through this path, and no other role has access to it.